**Progress updates defined**

A progress update is a short note that Claude writes between tool calls, and an application can show it to users while Claude's reasoning stays hidden. On supported models such as Claude Opus 5.6, each update is a separate `thinking` block with its own signature. Setting `display: "updates"` and sending the `thinking-display-updates-2026-08-18` beta makes every `thinking` block that has text an update. Without that beta, `"updates"` returns a 400 `invalid_request_error`. Some update blocks are empty under any `display` value, and an application shows nothing for those.